**The `$schema` field in MCP schemas**

The `$schema` field lets a schema embedded in a Model Context Protocol (MCP) message state its dialect, the JSON Schema version it follows. Under SEP-1613 (created 2025-10-06), a schema MAY include this field to declare a dialect other than the default, JSON Schema 2020-12. The proposal's example shows the form of a declaration, here naming 2020-12 itself:

```json
{
  "$schema": "https://json-schema.org/draft/2020-12/schema",
  "type": "object",
  "properties": {
    "name": { "type": "string" }
  }
}
```

SEP-1613 is a historical record, and the current MCP specification is authoritative.